The beta Create a Message endpoint of the Claude API, `POST /v1/messages`, accepts four headers, and all four are optional. Three of them take a string: `anthropic-version`, `anthropic-user-profile-id` and `anthropic-workspace-id`. The remaining one, `anthropic-beta`, takes an array of beta values, typed as `AnthropicBeta`. These headers travel alongside the request body, which holds parameters such as `max_tokens` and `messages`.